Rhiannon runs IT for a regional insurer whose claims system is decades old. Three vendors have pitched her AI tools that write and change code, and every demo looked good on a small sample project. She wants a checklist that tells her which tool will cope with the real system.

Anthropic's Code Modernization Playbook gives one. For organizations evaluating agentic coding solutions for code modernization, it names five capabilities to assess: deep codebase awareness, working with all existing tools, flexible deployment ("running anywhere"), security by design, and advanced features. The playbook says these capabilities determine whether a tool can handle the complexity of real-world legacy systems. Rhiannon can turn the five into the columns of a scorecard and ask each vendor to show evidence under every heading.